An agency owner wants a recurring morning briefing for each of her clients, delivered at local time. She has three questions: how finely she can set the time, what happens when the clocks change, and how many schedules she can have.

Claude Managed Agents scheduled deployments use 5-field POSIX cron with minute granularity, so the minute is the smallest unit she can set. Each schedule carries an IANA timezone name, and daylight saving time follows the wall clock, meaning the expression refers to local time in that zone.

```json
"schedule": {"type": "cron", "expression": "0 7 * * 1", "timezone": "America/Los_Angeles"}
```

This example fires on Mondays at 7:00 in Los Angeles. The limit is 1,000 scheduled deployments per organization, which is the number she should plan her client schedules against.